Extended thinking, the Claude API mode with a developer-set budget (`thinking: {type: "enabled", budget_tokens: N}`), is still accepted on Claude Opus 4.6, Claude Sonnet 4.6, and Claude Mythos Preview. It is deprecated on the two Claude 4.6 models. On all three, developers should consider moving to adaptive thinking (`thinking: {type: "adaptive"}`), in which Claude determines when and how much to think.